Modify Your Claude Code Desktop by MakeBox is described in its Claude marketplace listing as a mod. In this usage, a mod is a plugin that loads its own code inside Claude Code. The plugin's purpose is to customize the appearance of Claude Code in the Claude desktop app, and its code runs from within Claude Code once loaded.